**Q: Can I have an MCP server send a bearer token when it calls my webhook? A shared-secret signature alone seems unusual.**

The MCP Events extension (SEP-3415, created 2026-10-05, Final) defines HMAC as the only authentication mechanism between the MCP server and the callback endpoint. It offers no bearer-token pass-through, OAuth client-credentials grant or OIDC identity tokens. HMAC alone is the dominant pattern for product webhooks: Stripe, GitHub, Slack and Twilio all authenticate deliveries that way. It also keeps the server's credential surface to a single secret per subscription.

HMAC is verified after routing, so it does not help when your infrastructure requires transport-level authentication first, such as an mTLS-only mesh. In that case, point the callback at a forward proxy you control, which terminates HMAC and re-authenticates downstream.